**Q: Last time I switched my laptop from one claude.ai organization to another, my Claude Code Remote Control session seemed fine for hours and then died with an HTTP 404. I assume that's still how it goes, and I just have to remember what the 404 means?**

That behavior is out of date. Claude Code 2.1.234, released August 17, 2026, replaced it. From that version, signing the computer in to a different claude.ai account or organization stopped the running Remote Control session within seconds and told you why. The misleading HTTP 404 that used to surface hours later went away for this case. The switch still ends the session, so expect that whenever you change the account or organization on that computer, but the stop comes promptly and with an explanation.